**Reusing a pre-warmed checkout**

If a host already holds a pre-warmed checkout, a Claude Code self-hosted runner (public beta on Team and Enterprise plans) can treat that folder as the repository's clone. Three conditions apply: the runner is at `--capacity 1`, no `checkout` hook prepares that repository, and Claude Code is v2.1.328 or later. No mapping exists until you add one. On the command line, write `--repository-folder <owner>/<repo>=<folder>` once for each repository. In the environment, list the mappings with commas in `SELF_HOSTED_RUNNER_REPOSITORY_FOLDER`:

```
SELF_HOSTED_RUNNER_REPOSITORY_FOLDER=<owner>/<repo>=<folder>,<owner>/<repo>=<folder>
```